How can a Claude API conversation resume, without hand-removing thinking blocks from its history, once a block has failed the prefix check and been reported as bound to a different conversation? A beta control handles this, but it has to accompany the retry and all requests after it in the same conversation. With Claude Sonnet 5.5 or Claude Haiku 5.5, it functions only when `thinking` has type `"adaptive"`. The control is the `thinking-binding-controls-2026-08-01` beta header combined with this request setting:

```json
"thinking": {"type": "adaptive", "block_binding": {"prefix_mismatch_behavior": "drop_block"}}
```